**`deny` as the `evaluated_permission` of a custom tool call**

`deny` is a value that `evaluated_permission` can hold on a custom tool call event in Claude Managed Agents, which the Go SDK exposes under `client.Beta`. A custom tool is one that the client application executes. For a `deny`, two actions are off limits: running the tool and sending a custom tool result for that call. A Go client therefore makes no `client.Beta.Sessions.Events.Send` call with an `OfUserCustomToolResult` for it. Applications that rely on the SDK's session tool runner should use the latest SDK, because an older runner can run a denied call.